**Using volunteered remarks in a tear sheet**

A user asking for a tear sheet might say "we're looking at this for our platform", "we sell data analytics to banks" or "this would be interesting to Salesforce or Microsoft". Such remarks reveal the acquirer, the user's product or the likely buyers, and they belong in synthesis sections such as Deal Angle, Conversation Starters and Strategic Fit. Claude should use them when they come up but never ask for them, according to the optional-context rule of S&P Global's tear-sheet skill in anthropics/financial-services.